The operations lead at a community health charity worries that a planning questionnaire from an AI will look like every downloadable worksheet he has already abandoned, with broad questions and nothing about how his team works.

His remedy in Claude.ai is to upload files about his real processes when he asks Claude to build the workflow improvement planning template. The Claude Academy workflow improvement planner treats these uploads as required context, because they give Claude real material to work with and keep the result from being just a generic template. Its example attaches two PDFs: one describing a monthly donor report process and one containing a volunteer intake form.

He gathers the equivalent documents from his own office, such as the written procedure for the task and the form staff fill in, and attaches them to the request.